Roles from a different AWS account, roles that have a path and roles carrying another stack's digest are all turned away from an Enterprise Frontier Safeguards (EFS) S3 bucket when their names begin with Anthropic's role prefix. The bucket policy exempts only same-account roles without a path whose names start with `anthropic-efs-<RoleDigest value>-`. A customer's role is caught by the same rule, the deploying role included. To stay clear of it, avoid the string `anthropic-efs-` in the role's name and in its path.